**Auditing, rerouting or modifying a sandbox's outbound traffic**

Control over outbound network requests from an agent's sandbox can come from customizable proxies that audit, reroute or modify egress, from zero-trust secrets injection, and from connections to internal services over the provider's own network. Among the sandbox providers Anthropic listed for Claude Managed Agents on May 19, 2026, the one described with these controls was Cloudflare, which uses microVMs and lighter-weight isolates to run sandboxes at scale.